Anthropic's 2026 State of AI Agents Report argued that the move toward automated workflows and multi-step agentic systems fundamentally changes what organizations require from AI. It named three requirements for models. They must be secure when handling proprietary data, they must be compliant with industry regulations, and they must be robust against adversarial attacks, with jailbreaks given as the example of such an attack.